**Three steps from an image to a Pydantic object with LlamaIndex**

Turning an image into a Pydantic object takes three Python statements in the March 8, 2024 Claude Cookbook notebook on LlamaIndex multi-modal use, once the schema class (`TickerList`), the images (`image_documents`) and the prompt (`prompt_template_str`) are defined. Step one creates the Anthropic multi-modal LLM with a `max_tokens` value of 300. Step two assembles the program, and step three calls it. The assembling is done by `MultiModalLLMCompletionProgram.from_defaults`.

```python
from llama_index.core.program import MultiModalLLMCompletionProgram
from llama_index.multi_modal_llms.anthropic import AnthropicMultiModal

# 1. create the LLM
anthropic_mm_llm = AnthropicMultiModal(max_tokens=300)
# 2. assemble the program
llm_program = MultiModalLLMCompletionProgram.from_defaults(
    output_cls=TickerList,
    image_documents=image_documents,
    prompt_template_str=prompt_template_str,
    multi_modal_llm=anthropic_mm_llm,
    verbose=True,
)
# 3. run it
response = llm_program()
```